**Can I put an `"only"` filter on `user_input` in web fetch's `url_sources`, to accept just some user links?**

No. In the `url_sources` parameter of the Claude API's web fetch tool, which limits where fetchable URLs may come from, `user_input` is on or off: its `type` is `"all"` or `"none"`. The `"only"` and `"except"` filters name tools, and they are accepted on `client_tool_results` and `server_tool_results`. All three keys take `{"type": "none"}`.

This example ignores user-supplied links and accepts server results only from web search, which must also be in the request's `tools` array:

```json
"url_sources": {
  "user_input": { "type": "none" },
  "server_tool_results": {
    "type": "only",
    "tools": [{ "type": "tool_reference", "name": "web_search" }]
  }
}
```

Restricting by site is the job of `allowed_domains` and `blocked_domains`.